The `/subpoena-triage` skill in Anthropic's claude-for-legal litigation-legal plugin loads three pieces of context. The first is the subpoena itself, which the user supplies by path or drops into the session. The other two are configuration files:

```
~/.claude/plugins/config/claude-for-legal/litigation-legal/matters/_log.yaml
~/.claude/plugins/config/claude-for-legal/litigation-legal/CLAUDE.md
```

`_log.yaml` serves for related-matter lookup and legal hold status. `CLAUDE.md` supplies the landscape of regulators the company deals with, its house privilege conventions and its escalation norms.